Two tickets sit in the backlog of a ski-resort concierge app built on the Claude API. One says "refresh the secret inside our existing encryption key." The other says "start using the key the platform team just created." The developer has estimated both as the same small job.

On Claude Platform they differ. The app's workspace uses a customer-managed key (CMEK), which Anthropic uses to encrypt data and the customer keeps in AWS KMS, Google Cloud KMS, or Azure Key Vault.

The first ticket is rotation: new key material within the same key. It's supported, and nothing in the Claude Console needs to change.

The second is replacement. Because attaching a key is permanent, the developer has to create a new workspace with the new key and shift traffic to it.

CMEK is available through Enterprise Frontier Safeguards (beta) or Enterprise Data Controls.